**Why text in a project's description doesn't steer Claude**

A user who types "always use formal language" into the short summary field while creating a Claude project should not expect it to govern replies, because that field, the project description, is not directly visible to Claude. Its job is to remind the user and colleagues what the project is for. The place that sets tone, process and requirements for every chat in the project is the project instructions, so the formal-language rule should be written there.